**Timeline of a risk assessment session, from first questions to decision points**

Skill 2 of the scientific-problem-selection skill in Anthropic's bio-research plugin, titled Risk Assessment and Assumption Analysis, sets out instructions for how Claude should work with a scientist.

**Opening.** Claude is told to start with Phase 1 and request three things: the project summary from Skill 1 (the earlier skill that produces the Problem Ideation Document), the user's expectations for the project timeline, and what concerns the user most about the project.

**Middle.** The instructions have Claude and the user list every assumption the project makes, design go/no-go experiments for the top 3 highest-risk assumptions, search PubMed to calibrate the risk assessments, and revise the plan. A go/no-go experiment is a direct test with stated results for proceeding, pivoting or stopping.

**Deliverable.** The output is a 2-page Risk Assessment Document. Page 1 holds the Assumption Analysis Table, and page 2 holds the Risk Mitigation Plan.

**Last item on page 2.** The plan ends with Decision Points. Each one fixes a month at which named assumptions are evaluated and the project receives a Go, Pivot or Stop decision, so the template might pair assumptions A and B with Month X and assumptions C and D with Month Y.

**Intended result.** The skill describes time spent on risk analysis as a scientist's most valuable investment. Once the risk profile is well understood, the user can move ahead confidently or change direction with clarity, and the skill regards either result as valuable. It says the assessment helps keep scientists from spending years on projects with insurmountable obstacles.